Diagnose the problem first when a Claude API agent runs for a long time. If the transcript is cluttered with outdated tool output and thinking that has already finished, the pattern to reach for is context editing. If the whole conversation is heading toward the context window limit or past it, the answer is compaction. If the agent has to remember something after the current conversation ends, it needs memory. An agent can show every one of these symptoms, and combining the three patterns is common in long runs.